**Which URL schemes should my browser driver accept?** *I've only been thinking about hostnames so far.*

Most drivers need just `http` and `https`. The browser toolset (beta, in Anthropic's Python and TypeScript SDKs) doesn't check a URL's scheme, so the job falls to you: your driver, the code that operates the browser for Claude, must refuse every scheme you don't intend it to open. Examples include `javascript:`, `view-source:`, `data:`, and `file:`.

An allowlist fits this well. Anthropic's example URL policy, the function the SDK calls before `navigate`, permits only `http` and `https` URLs plus `about:blank`, though that example isn't production grade.